Recorded but not enforced is one possible outcome of the prefix check in Claude's preserved thinking. It can occur when a request omits `prefix_mismatch_behavior`, the field that says how to treat a changed history before a thinking block. A developer who sees this outcome should not expect it to repeat, since a subsequent request may be rejected with a 400. The name for the record-only case is `thinking_mismatch_allowed`.